**Calling app-only MCP tools from a Claude Code Mod**

Some MCP (Model Context Protocol) tools are marked app-only, with `_meta.ui.visibility: ["app"]`, and the model doesn't see them. A Claude Code Mod can still call one of these tools while it remains hidden from the model. Version 2.1.353 made that possible on December 18, 2026, through an option passed to `$.mcp.call`:

```
{ asApp: true }
```